A paid subscription is not needed to speak prompts into Claude for iOS or Claude for Android. People on the Free plan have the same access to the feature as those on Pro, Max, Ultra, Team, or Enterprise. The feature in question is dictation, which all Claude users can use, although its non-English language support remains in beta.